An office manager who used the earlier Claude in Slack sets her own reminders to go back to threads, re-explain last week's discussion and nudge Claude for the next step. She has heard of a newer version and worries about learning a whole new tool.

Claude Tag is the next generation of Claude in Slack, and it lives in the same place. Claude in Slack switched over to the Claude Tag experience on August 3, 2026, and Claude Tag is in beta on Team and Enterprise plans. The familiar ways of working still apply, so her habits carry over.

Four abilities are added. Claude remembers context across days, schedules its own follow-ups, checks in proactively, and acts under its own identity. For her, that means less re-explaining, and Claude can post when a job finishes or tag her when a thread stalls. A Primary Owner or Owner opts the organization in.